An expired Claude request is one that your authorization server saved more than 30 minutes before the moment it would redirect. During sign-up from a connector, part of the signing in with Claude beta on Claude Platform, Claude refuses a redirect for such a request. Your server therefore skips the redirect to the request's `redirect_uri` and tells the person to connect again from Claude. Compare the current time with the time you stored alongside the request to detect this case.